**Showing one folder level of a memory store**

To display only what sits directly inside `/notes/`, a tool needs to choose a directory and cap how far down it looks. The list-memories call for Claude Managed Agents memory stores (beta), `GET /v1/memory_stores/{memory_store_id}/memories`, does both. The directory is given with its trailing slash, which is required, and matching by whole segment keeps `/notes-archive/todo.md` out. The cap has two settings: `1` for immediate children, and `0` or nothing for everything beneath; a value like `3` draws a `400` error. The parameters are `path_prefix` and `depth`.

```
GET /v1/memory_stores/{memory_store_id}/memories?path_prefix=/notes/&depth=1
```